**List Models on Claude Platform on AWS**

Claude Platform on AWS serves List Models (`GET /v1/models`, in the beta API reference) from the regional host `aws-external-anthropic.$AWS_REGION.api.aws`. The request is signed with AWS SigV4 through curl's `--aws-sigv4` option, and `--user` supplies the access key ID and secret access key. Three headers go with it: `anthropic-version`, `x-amz-security-token` for the session token, and `anthropic-workspace-id` for the workspace.

```bash
curl https://aws-external-anthropic.$AWS_REGION.api.aws/v1/models \
    -H 'anthropic-version: 2026-10-21' \
    --aws-sigv4 "aws:amz:$AWS_REGION:aws-external-anthropic" \
    --user "$AWS_ACCESS_KEY_ID:$AWS_SECRET_ACCESS_KEY" \
    -H "x-amz-security-token: $AWS_SESSION_TOKEN" \
    -H "anthropic-workspace-id: $ANTHROPIC_AWS_WORKSPACE_ID"
```